LILT's plugin for Claude accepts content for brand-aligned translation through a simple prompt, according to its Claude marketplace listing. The user has two options for how the work is done: customized AI translation or human-verified translation. LILT says this arrangement ensures the highest quality while the user maintains full control.